The help desk at a retail chain gets tickets saying "my attachment failed and now I can't send my question" from staff using claude.ai. The developer of the chain's screening server wants refusals to explain themselves.

With file checks, an Inference hooks beta for Claude Enterprise organizations, the server's wording usually reaches the member. After the AI security server denies an upload, the message shown is usually the server's `deny_reason` followed by the organization's custom blocked prompt message. The developer can put the specific cause in `deny_reason` and general guidance in the custom message.

Display isn't guaranteed. Some screens and older versions of the apps can show a general error or no text instead. The refused file isn't sent, and the member might need to remove it before sending what they typed, so the help desk's script should include that step.